**First week with the Anthropic SDK. I have a `wrkspc_...` ID. What Python prints the custom limits set on it?**

Hand that ID to `client.organization.workspaces.rate_limits.list()` as its positional argument, then loop over the result. The loop requests further pages automatically.

```python
import anthropic

client = anthropic.Anthropic()

rate_limits = client.organization.workspaces.rate_limits.list(
    "wrkspc_01JwQvzr7rXLA5AGx3HKfFUJ"
)

for entry in rate_limits:
    print(entry.group.type)
    for limit in entry.limits:
        print(f"  {limit.type}: {limit.value}")
```

Called this way, it returns the workspace's rate limit overrides, meaning the values set on the workspace rather than inherited from the organization. The method is part of the Rate Limits API within the Admin API. Put an Admin API key in `ANTHROPIC_API_KEY` for the default client. A key scoped to a single workspace won't work, even though you are asking about one workspace.